Someone researching a keyword in Claude may want numbers, such as search volume, cost per click (CPC), and difficulty for both search engine optimization (SEO) and paid search. That person may also want search intent, related keyword suggestions, Google autocomplete ideas and content ideas. All of these fall under keyword research in the marketplace listing of the Ubersuggest plugin, whose tools include `keyword_overview`, `keyword_metrics`, `keyword_suggestions`, `content_ideas` and `google_suggestions`.